**How Docker, Modal and Kubernetes divide the hosting jobs**

The three tiers in the Claude Cookbook's Claude Agent SDK hosting guide (May 22, 2026) differ in who performs the four hosting jobs: spawning containers, routing requests to the container that owns a session, managing lifecycle, and persisting transcripts. At tier 1, Docker, you do all four by hand. At tier 2, Modal takes over spawn and lifecycle. At tier 3, Kubernetes plus a small gateway handles all four. The agent container itself never changes.